**Are the timestamps on a tunnel object Unix seconds? And how can I tell from the object whether the tunnel is archived?**

They are RFC 3339 datetime strings, not Unix numbers. The `BetaOrganizationTunnel` object, which the Claude Admin API's deprecated beta Archive Tunnel endpoint returns for an MCP tunnel, has two of them. `created_at` records when the tunnel was created, for example `"2024-10-30T23:58:27.427722Z"`. `archived_at` records when it was archived, for example `"2024-11-01T23:59:27.427722Z"`.

To answer your second question, read `archived_at`: it is `null` for a tunnel that has not been archived and a datetime string for one that has. `created_at` is always a string.